An engineering manager set up a routine in Claude Code that posts status updates to the team's Slack channel. She wants the message sent when she decides, and she currently ends her prompts with "don't post anything yet" as a precaution.

Her routine is a Claude Code skill, and by default Claude can invoke a skill when it seems relevant. One line in the frontmatter of `SKILL.md` changes that:

```yaml
disable-model-invocation: true
```

Claude then can't invoke the skill on its own, while she can still type `/send-slack-message` herself. The field is meant for workflows that have side effects or whose timing the user wants to control, such as `/commit`, `/deploy` or `/send-slack-message`. For a deploy skill, it keeps Claude from deciding to deploy just because the code looks ready.